An administrator who has finished SSO but has not yet confirmed that custom roles or connectors work is not ready to put the product in front of users. Identity, access controls, and connectors (the links between Claude and tools like Slack or M365) all need to be confirmed working first. Only then does the enterprise rollout move on to deploying Claude Cowork, starting with the Claude Desktop app.